**Q: Pretty sure Claude Code 2.1.72 had four effort levels, with max at the top. Am I remembering that correctly?**

No, max was removed in that release. Claude Code 2.1.72 simplified the effort levels to three: low, medium and high. They came with new symbols (○ ◐ ●), and a brief notification took the place of the persistent icon. To reset effort to the default, the command is:

```
/effort auto
```

The next release, Claude Code 2.1.73, improved `/effort` so that it works while Claude is responding, which matches how `/model` behaves.